Tools on a Model Context Protocol (MCP) server should return focused, relevant data, carry concise descriptions, and let agents filter or paginate what comes back. Code execution, which some clients support, is another aid, since it can help agents filter and process data efficiently. These points are grouped under "Context Management" in the first phase, Deep Research and Planning, of the mcp-builder skill in Anthropic's anthropics/skills GitHub repository.